A simple "hello world" cost $0.0003 and a complex architectural analysis cost $0.34 in the real Claude Code examples that Kashyap Coimbatore Murali reported. He also gave a range of $0.0001-0.0003 per query for simple development tasks on Haiku through the pay-per-token API, meaning quick questions, simple functions and code snippets with 200-500 tokens of input and 10-50 of output. These figures appear in "A quickstart to measuring the return on your Claude Code investment", whose pricing list names Haiku 3.5.